`HasLicense()` is a method on the `ICustomizedUIMgr` interface of the Zoom Meeting SDK for Windows. The official SDK demo checks it as a hard gate:

```cpp
SDKError err = m_pCustomUIMgr->HasLicense();
if (err != SDKERR_SUCCESS) {
    // Demo aborts here
}
```

The Zoom plugin's Custom UI architecture page takes a softer line. It says modern SDK licenses may include Custom UI by default, and that it is safe to log a warning and continue when the check fails, because the SDK will return errors on actual API calls if the license is truly missing.